The policy-redraft skill in Anthropic's claude-for-legal regulatory-legal plugin sets its redline granularity at the smallest possible edit. It gives an order of preference: strike a word before a sentence, a sentence before a paragraph, and a paragraph before a section. The redraft touches only the sections affected by the gap, meaning the shortfall between the policy and the rule, and it does not restyle the whole policy.